# Decision Guide: Lowering the Cost of Claude Platform Workloads

The Claude Platform offers several ways to reduce spending, and each one suits a different kind of workload.

**Can the results arrive later?** If so, consider batch processing. It handles large volumes of requests asynchronously, meaning that the caller does not wait on each response in turn, and it does so at reduced cost. Anthropic's Claude Platform page advertises a 50% saving.

**Are the prompts long?** Prompt caching is the feature to examine. Developers use it to give Claude background knowledge and examples. For long prompts, Anthropic says that it cuts costs by up to approximately 97% and latency by approximately 60%. The cost figure is an upper limit, and both numbers are approximate.

**Do tasks differ in difficulty?** Effort is the setting that lets a developer choose how hard Claude works on a task.

**Would a different model use fewer tokens?** Models are priced per million tokens, so token use matters along with the rate. Box gave one data point in a testimonial on the Claude Platform page. Its customers use Box AI on enormous amounts of content, which the company says makes speed and cost a top priority. In Box's evaluations, Claude Opus 5.5 consumed a third of the tokens that Opus 5 did, and its answers were 40% less verbose with no loss of accuracy. Box expects the difference to matter a lot for teams running agents across their content in areas like financial services and the public sector. These are Box's own measurements.